The board of an animal rescue meets on Thursday, and its secretary has been pasting paragraphs from the annual impact report onto slides. The slides are crowded, and nobody across the room will be able to read them.

Since the report was written with Claude, she can continue that conversation and have Claude convert it into a PowerPoint presentation. A follow-up prompt sets the length, the occasion and the style:

```
Convert this report into a 10-slide PowerPoint presentation for our board meeting. Lead with impact, use visuals heavily, keep text minimal. Include the key data points but focus on story and achievement.
```

This asks Claude for a 10-slide deck that opens with what the rescue achieved, relies on visuals and keeps the wording short, while retaining the key data points.